Building stakeholder confidence is the stated reason for sharing validation output together with an analysis. Issues that a validation turns up should be fixed and the analysis validated again. A check is advised ahead of any high-stakes presentation or decision, and quick analyses are also said to gain from a sanity check, which "takes a minute and can save your credibility". This advice comes from the tips for `/validate-data`, a skill in Anthropic's Data Analyst plugin.